**It worked under the developer's test identity**

A chip design firm tested its documentation agent in staging, where a self-hosted Claude Managed Agents server reached the model gateway with the `azure` credential supplier. Production servers will run under a different Azure identity, and the gateway's Microsoft Entra ID app registration requires an app role. The team wonders whether the staging result is enough.

It isn't. The `azure` supplier's token is issued to the server's own Azure identity, which is set up the same way as Entra ID authentication for Microsoft Foundry. Two steps come before relying on it:

1. Assign the required app role to the production identity before starting the server. A role assigned later takes effect only when the server gets another token.
2. Run a turn through the gateway under the identity that the production servers will use.